**What `caller` reveals about a `tool_use` block**

The `caller` field tells an application where a `tool_use` block on the Claude Messages API originated. When it names code execution, Claude's code made the call through programmatic tool calling. Async tools don't cover such a call, so a `tool_result` with `status: "running"` isn't an option for it. Reply with a final result instead, and do so within about 4 minutes, because that is how long the code waits.